Nadia is wrapping the Claude Code SDK in an internal chat tool. Her users stare at an empty panel until a whole reply arrives, and she keeps a home-made list to match up messages and record what the user sent.

Three SDK additions replace those workarounds. Version 1.0.109 of Claude Code (September 9, 2025) added partial message streaming, switched on with the `--include-partial-messages` CLI flag, so her tool can receive pieces of a message. Version 1.0.86 (August 22, 2025) added `--replay-user-messages`, which replayed user messages back to stdout, and added UUID support for all SDK messages, giving her identifiers to match on.

The product name changed afterward: in version 2.0.0 (September 29, 2025) the Claude Code SDK became the Claude Agent SDK.